If a fallback model never ran and the refusal came back to you, check how the Claude API request was built. Did it use a message thread? A model in the chain may have been skipped, and you reach it by dropping the thread and submitting the entire conversation. Did it include a schema for structured outputs or strict tool use? Some such requests aren't retried on another model. Both are known conditions of the server-side fallback beta.